**The `@server:protocol://resource/path` format**

`@server:protocol://resource/path` is the format for referencing an MCP resource in a Claude Code prompt. It begins with `@` and the MCP server's name, followed by a colon and the resource's address. For example, `@github:issue://123` points to a resource on the `github` server, and `@docs:file://api/authentication` points to one on the `docs` server. A single prompt may contain several such references. With `claude -p`, the mention stays plain text.

```text
Can you analyze @github:issue://123 and suggest a fix?
```